**A successful Claude Tag update that points Claude at different code**

No error appears, yet the Bundle now grants `shop/web`, a new repository, and has lost the original, which was renamed `shop/web-legacy`. This can follow from sending a saved list after a GitHub rename. If something else took the old name and the beta Claude Tag API for Claude Enterprise accepts it, the new holder gains access, while a renamed repository or GitHub organization that you left out is removed. The outcome comes from an accepted former name in Update Bundle Repositories.